Rows marked `weak` or `none` are the ones that matter in a civil element chart, and finer scoring is avoided on the view that over-calibrated strength scores are noise. The scale therefore has only two other values, `strong` and `moderate`. Separately, every cell takes one of five states: `supported`, `partial`, `disputed`, `gap` or `needs-discovery`. Both sets of labels, and the advice to keep strength simple, come from the `claim-chart` skill in the litigation-legal plugin of Anthropic's claude-for-legal repository.